A design studio's font-collecting assistant saves typeface archives from foundry websites, and its developer invented a status field with values like "pending" and "done" to tell Claude how each transfer is going. Claude's browser use tool (`browser_toolset_20260801`, a client toolset that your application executes for Messages API requests) already defines a vocabulary for this. Your tool result can carry a `browser_state` block, and that block's `state_changes` array accepts three download entry types:

| `type` | Always sent | Optional |
| --- | --- | --- |
| `download_started` | `download_id`, `url` | none |
| `download_completed` | `download_id`, `url` | `path`, `size_bytes` |
| `download_failed` | `download_id`, `url` | `error` |

Drop the custom status field and map each browser event onto one of these. An entry may hold only the fields its own `type` declares, so `size_bytes` doesn't belong on a start event and `error` doesn't belong on a completion.